**Two products, two thinking displays**

*We ship a customer chat window and a separate coding-agent console, both on the Claude API. Should they show the same thing while the model thinks?*

Likely not. The `display` field on the thinking configuration sets what streams during that phase, and the two interfaces suit different options. For the chat window, consider a readable summary of the thinking. For the agent console, consider the short progress notes written between tool calls, which only some models produce.

Test the summary before counting on it. On some models it arrives only when thinking ends, and then it fills none of the wait. Confirm which values your model supports, and time when the first visible content actually reaches the user in each product.